Which extended-thinking setting a Claude API request needs depends on the model generation. For older Claude models the request states a token budget, which has a minimum of 1024 and must stay below `max_tokens`, in the form `thinking: {type: "enabled", budget_tokens: N}`. With `max_tokens` at 16000, a budget of 16000 is therefore too large. Opus 4.6+, Sonnet 4.6+ and Fable / Mythos 5/5.1/5.2 should use the newer mode, which is also the default and sole mode on Claude Haiku 5.5. That mode is adaptive thinking, sent from the Python SDK as `thinking={"type": "adaptive"}`.